**New to OpenTelemetry: can I just watch the spans in my terminal?**

*I've never used tracing before. I'd like to run my PHP script against the Claude API and see whatever the Anthropic PHP SDK records, printed right there. Which classes do I need?*

Three classes do it. `ConsoleSpanExporterFactory` creates an exporter that prints to the console, `SimpleSpanProcessor` wraps that exporter, and `TracerProvider` takes the processor:

```php
use OpenTelemetry\SDK\Trace\SpanExporter\ConsoleSpanExporterFactory;
use OpenTelemetry\SDK\Trace\SpanProcessor\SimpleSpanProcessor;
use OpenTelemetry\SDK\Trace\TracerProvider;

$tracerProvider = new TracerProvider(
    new SimpleSpanProcessor((new ConsoleSpanExporterFactory())->create()),
);
```

A span is the record of one traced operation, and with this provider each Anthropic PHP SDK span is printed to the console. Building the provider is only the first step: register it before the first Claude API call that you want traced.